The relay-mode Project instructions of the Managed Agents MCP server (TypeScript) quickstart, in anthropics/claude-quickstarts, cover turns that do not end normally. They are addressed to the frontend Claude, which relays messages to a backend Managed Agent, and concern the `status` returned by the `wait_for_idle` tool. The wording is: "If `wait_for_idle` returns `status: "timeout"`, tell the user it's still running and offer to keep waiting. If it returns any status other than `"idle"` or `"timeout"`, tell the user the turn stopped early and give the status."